To undo an attachment on a Managed Agents session, identify the attachment itself first and its session second. With the Anthropic Java SDK, the `sesrsc_` identifier from `resource.id()` leads the argument list, and `session.id()` travels inside the params object. This is the reverse of the add call, which leads with the session ID. The method that performs the detach is `client.beta().sessions().resources().delete(...)`, used with `ResourceDeleteParams`.

```java
var detachParams = ResourceDeleteParams.builder()
    .sessionId(session.id())
    .build();

client.beta().sessions().resources().delete(resource.id(), detachParams);
```